Requests can arrive in bursts, and an estimate of Claude prompt cache hit rate suffers when it overlooks that. A developer without usage data has two preferred options: walking through sorted request timestamps and scoring hits against the cache's time to live (TTL), or approximating with Poisson arrivals when just the overall volume is known. Either one outperforms the shortcut that disregards burstiness, namely comparing the average gap between requests to the TTL.